**The server's release as the reference point**

The server's release anchors the self-hosted Claude Managed Agents move to Agent Sandbox `v1beta1` on GKE. Before sandboxes move, the server must already be on the latest release, and you need that release's archive with its images pushed. Each environment's sandbox values file, `cma-values.yaml`, then has to line up: any `image.tag` or `image.references` value must match the server's release, and `gke.sandboxAPIVersion` must be deleted if you had set it.